One shared file of constants feeds both the live view and the webhook handler of an amateur soccer league's scheduling app. The live view notices when the agent finishes a fixture list, yet the webhook handler never matches.

The cause is naming. In Claude Managed Agents (beta, header `managed-agents-2026-04-01`), persisted event types follow a `{domain}.{action}` convention, as in `user.message` or `session.status_idle`. Webhook event types form a separate list, and some of their names differ from those on the session stream:

| Channel | Event type |
| --- | --- |
| Session stream | `session.status_idle` |
| Webhook | `session.status_idled` |

The app needs one set of constants per channel. If the live view routes events by splitting the type at the dot, it also has to allow for event deltas. These are stream-only and are the exception to the `{domain}.{action}` convention.